**Stopping preambles and keeping a format steady**

The instruction "Skip the preamble and get straight to the answer." is one way to remove unneeded introductory text from an AI's reply. Prefilling, a technique that controls how the response begins, is the other. Prefilling also helps when the format varies from one response to the next, as does few-shot prompting, meaning examples added to the prompt. Anthropic recommends these remedies in the troubleshooting list of its November 10, 2025 guide, "Best practices for prompt engineering for 2026."